One log row per live reply is the goal for an online cooking school's technique coach: which message it was, why it ended and how many tokens Claude produced. The developer reads only the very last event of the raw stream, and every column comes out empty.

In a Claude Messages API stream (`"stream": true`), the final `message_stop` event carries only `{"type":"message_stop"}`. The values arrive earlier and in two places. The message `id`, which starts with `msg_`, is in the opening `message_start` event. `delta.stop_reason` and `usage.output_tokens` come near the end in `message_delta`, just before `message_stop`.

```
event: message_start
data: {"type":"message_start","message":{"id":"msg_...","type":"message",...}}

event: message_delta
data: {"type":"message_delta","delta":{"stop_reason":"end_turn"},"usage":{"output_tokens":12}}

event: message_stop
data: {"type":"message_stop"}
```

The logger should save the id at the start, collect the other two values from `message_delta`, and write the row when `message_stop` arrives.